Having purged an old project from Claude Code, Dmitri searched his home folder for the repository's name and was surprised to get hits inside `~/.claude/backups/`. He suspected the cleanup had failed.

It worked as designed. `claude purge` deletes state for a project, and `shell-snapshots/` and `backups/` under `~/.claude/` are not project-scoped, so the command leaves both alone. It warns about them in the plan it prints:

```text
shell-snapshots/ are not project-scoped and will not be touched
backups/ may still contain this project entry in old .claude.json snapshots (/home/user/.claude/backups)
```

The purge removes the project's entry from the live `~/.claude.json`, but older snapshots of that file in `backups/` may still hold it. Dmitri can delete `~/.claude/backups/` himself, at the cost of the earlier copies he could restore `~/.claude.json` from.